**Q: Can't find `maxIterations` on `MessageCreateParams.builder()` in Java. Where is it?**

It belongs to the outer builder, `ToolRunnerCreateParams`. In the Java SDK, `client.beta().messages().toolRunner(...)` creates the beta tool runner for the Claude API and returns a `BetaToolRunner`. The first request, meaning the model, token limit, user message and tools, is a `MessageCreateParams` passed to `.initialMessageParams(...)`. The loop bound is set alongside it with a `long` literal.

```java
BetaToolRunner runner = client.beta()
    .messages()
    .toolRunner(ToolRunnerCreateParams.builder()
        .initialMessageParams(MessageCreateParams.builder()
            .model(Model.CLAUDE_OPUS_5_6)
            .maxTokens(1024)
            .addUserMessage("Compare the weather in Boston and San Francisco.")
            .addTool(getWeather)
            .build())
        .maxIterations(10L)
        .build());
```

This example targets Claude Opus 5.6, and `getWeather` is your own tool. Iterate with `for (BetaMessage message : runner)`.